**Longest and shortest lifetime for an expiring Claude Files API upload? Go SDK. Was hoping for six months.**

Six months is beyond the limit. `ExpiresInSeconds`, the field of `anthropic.FileUploadParams` that sets when an uploaded file expires, accepts a whole number of seconds from 3,600 (1 hour) up to 7,776,000 (90 days). The clock starts at the moment of upload, and the value can't be changed later.

The longest allowed expiry looks like this inside the params you pass to `client.Files.Upload`:

```go
ExpiresInSeconds: anthropic.Int(7776000),
```

For the shortest, use `anthropic.Int(3600)`. Calling `client.Files` with no beta header requires Go SDK 1.65.0 or later. An expiry within this range still doesn't guarantee that the file is deleted.